A founder's platform now sells tailored AI assistants to dozens of businesses each quarter, and his four engineers can no longer hand-craft every one. He asks which company has dealt with this before.

Anthropic's article of October 5, 2026, on how Cresta built Conductor with the Claude Agent SDK, addresses teams in his position. It presents Cresta's approach as a useful reference point for any team whose product deploys custom agents faster than its engineers can hand-build them. Conductor is a meta-agent, meaning an agent that helps build other agents. Users describe what they want in natural language, and it guides the work from a blueprint through implementation, evaluation, and optimization.

The article also notes that with agents or meta-agents, the work after the initial build is often the hardest part. The founder should therefore study how Conductor supports evaluation and ongoing improvement, in addition to how it creates agents.